While Claude Code helps an engineer extend a Ruby inventory tool for a hardware store, the test calls to the Claude API begin returning 401. The `expires` time in `ant auth status` has passed, and the `anthropic` gem, through at least version 2.22.0, never renews an `ant auth login` sign-in. The engineer's instinct is to tell Claude Code to fix it.

The renewal should come from the engineer's own keyboard. At the Claude Code prompt, the engineer types:

```
! ant models list
```

With the Bash sandbox on, a run made by Claude Code itself can't save the new token, and the engineer may then have to sign in again. If the command above fails, the engineer types this at the same prompt:

```
! ant auth login
```

The sign-in is still good in this situation, so there is no reason to move to an API key.